**Pointing web search at your own endpoint**

An organization that runs its own search service can connect it to the bundled web search connector in Claude Desktop on 3P. The service must take a POST request with `{q}` JSON and answer with a `results[]` array. Its address goes in the `customUrl` field of the `managedMcpServers` entry whose `server` is `websearch`. That address has an effect only with `provider` set to `custom`; with `brave`, `tavily` or `exa`, it goes unused.